**Pre-registration and the cost-plausibility screen**

The pre-registration of a Claude model × effort cost search is the plan recorded in advance, which includes the quality floor fixed before round 1. It also records the outcome of the cost-plausibility screen, the check that decides whether each model tier stays in the grid or moves to the above-grid extension. Both the screen's verdict and the basis for that verdict go into the record.